An email-sorting tool pins its model in a config file as `claude-haiku-4-5@20251001`. The developer is moving the tool from Google's hosted Claude offering to the one Anthropic runs, has replaced the client, and is about to leave the config file alone.

That line needs an edit. Migrating from Claude Models on Google Cloud (Google managed) to Claude Models on Google Cloud (Anthropic managed) changes how IDs are written for models earlier than Claude 4.6. The `@` that precedes the snapshot date, the date at the end of the ID, becomes a hyphen:

```text
Before: claude-haiku-4-5@20251001
After:  claude-haiku-4-5-20251001
```

The date itself stays the same. Searching the codebase and config files for `@` inside model IDs turns up the other strings to review, and a test request afterward checks that the setup works.